### Where Claude Code reads `policyHelper`

`policyHelper`, the managed setting that has Claude Code run an executable to compute policy, is read from a single place: the managed source Claude Code would select under `"first-wins"`, the mode in which one selected source supplies the policy. Claude Code runs the helper only when that selected source is one of three kinds, namely the macOS plist, the Windows HKLM registry, or the managed settings file.